**What platforms and exact model IDs are listed for extended thinking? Filling in a config file.**

Extended thinking, the mode that uses thinking type `"enabled"` with a fixed `budget_tokens`, lists five model IDs:

```
claude-mythos-preview
claude-haiku-4-5-20251001
claude-opus-4-6
claude-sonnet-4-6
claude-opus-4-5-20251101
```

Its platform status is stable on the Claude API, Amazon Bedrock, Amazon Bedrock (`bedrock-runtime`), Claude Platform on AWS, Claude Models on Google Cloud (Anthropic managed), Claude Models on Google Cloud (Google managed), and Microsoft Foundry. Stable describes the platform status only: extended thinking itself is deprecated, and it is specifically marked deprecated on Claude Opus 4.6 and Claude Sonnet 4.6.